CMEK (customer-managed encryption keys) with AWS KMS has prerequisites in Claude that come before any setup. CMEK must be turned on for the organization, the Compliance API must be on, and Anthropic must have approved the organization for Access Transparency. The role of the person doing the setup in Claude matters too. On Claude Platform, that person must be an Organization Admin. On Claude Enterprise, that person must be an Owner or Primary Owner.